The built-in guard in Claude Code limits what mods can approve. A mod is a plugin whose event handlers run inside Claude Code, and unless the guard prevents it, a mod can approve many tool calls that your `deny` rules, `ask` rules, or `PreToolUse` hooks would stop. When the guard is loaded, a user's mod can't do this by default.